**Can `text_editor_20250429` truncate file views?**

*Tried to cap how much of a file Claude sees. We're on `text_editor_20250429`. Supported?*

Not on that version. The optional `max_characters` parameter, which controls truncation when Claude views large files, arrived with `text_editor_20250728` on July 28, 2025, and it is compatible only with that version of the text editor tool and later ones. The July release also fixed some issues and was otherwise identical to `text_editor_20250429`.

Change the `type` and add the parameter to the tool definition in your Messages API request:

```json
{
  "type": "text_editor_20250728",
  "name": "str_replace_based_edit_tool",
  "max_characters": 10000
}
```

Because the parameter is optional, you can also adopt the newer version without setting it.